**README: `advised_call`, a small Python helper for the Claude advisor tool**

This helper wraps the Anthropic Python SDK so that a Messages API request includes the advisor tool, which is in beta. The tool lets an executor model consult a higher-intelligence advisor model for guidance while generating.

```python
import anthropic

client = anthropic.Anthropic()

def advised_call(prompt, executor="claude-sonnet-5", advisor="claude-opus-5-6"):
    return client.beta.messages.create(
        model=executor,
        max_tokens=16000,
        betas=["advisor-tool-2026-03-01"],
        tools=[
            {"type": "advisor_20260301", "name": "advisor", "model": advisor}
        ],
        messages=[{"role": "user", "content": prompt}],
    )
```

**Arguments.** A request names two models. `executor` fills the top-level `model` field, and `advisor` fills the `model` field inside the tool definition. The defaults pair a Claude Sonnet executor with a Claude Opus advisor. Any other combination must be a valid pair.

**Scope.** The helper targets the Messages API only, where the advisor is a tool of type `advisor_20260301` in the request's `tools`. Claude Managed Agents uses another mechanism: you set `advisor` in the agent's `multiagent` block. That product offers no `max_uses` or `max_tokens` options for the advisor.

**What happens to advisor output.** It is returned in the API response, and nothing is stored server-side after the response. Keep the returned object if you need a record of the call. With the default `claude-opus-5-6` advisor the advice is encrypted and unreadable to your application, while `claude-opus-4-8` returns advice you can read. The advisor tool is eligible for zero data retention (ZDR), although restrictions apply to Covered Models.